No audio output from a Zoom Video SDK virtual microphone on Windows has one cause listed in the Zoom plugin's "Send Raw Audio" example: the mic was set as the external audio source, but audio was never started. Setting it with `setExternalAudioSource()` must be followed by a second call on the audio helper, which fires the mic's `onMicStartSend` callback.

```cpp
// Start audio (this triggers onMicStartSend)
audioHelper->startAudio();
```

That required follow-up is `startAudio()` on the `IZoomVideoSDKAudioHelper`.